**Keeping the default project folder allowed**

By default, Claude Desktop stores project files in `~/Claude/Projects`. An administrator who limits workspace folders in Claude Desktop on third-party (3P) can see how to keep that location available by looking at the Restricted and Locked down security profiles, which are example sets of configuration keys. Each of them allows that path together with `~/Documents/Claude`, using this list:

```json
[{"path":"~/Documents/Claude"},{"path":"~/Claude/Projects"}]
```

The key that holds the list is `allowedWorkspaceFolders`.